A search by event ID can come up empty when debugging an interrupt in Claude Managed Agents. Interrupt events (`user.interrupt`) may currently carry a blank ID, so there may be no value to match. The workaround is to note the IDs of neighboring events and use them together with the interrupt's `processed_at` timestamp. If the session was sitting at its budget cap when the interrupt went out, skip the search entirely, since such an interrupt is never stored.